**Worked Example: Editing a Recorded Interview with Cardboard**

Suppose a podcaster has a long filmed interview and wants a short vertical clip from it. The example below uses only capabilities that Cardboard, the AI video editor in the Claude marketplace, claims in its listing.

The podcaster starts by asking for the interview to be reduced to its best moments. Cardboard says it can do this for a long video, and that it can also pull highlights from hours of footage or reshape the result as a vertical Reel, Short or TikTok. The podcaster asks for a TikTok version.

Next comes cleanup. The request is to take out pauses, filler words and bad takes, all of which the listing says Cardboard can remove. The podcaster remembers one remark by the guest and asks Cardboard to find the exact moment it was said so the clip can open there. Where the talk describes a place, the podcaster asks for B-roll, meaning supplementary footage shown over the speech; Cardboard offers stock or archival B-roll for spots where it fits.

Finishing touches follow. The podcaster adds word-by-word captions and an animated title, then music. Sound effects and a voiceover are also available. Because the format is now vertical, the podcaster has Cardboard reframe the picture to keep the speaker in shot, and finishes with a color grade to change the look. Background removal is another listed option.

The project is saved to the podcaster's Cardboard account, is reopened later in a different chat, and is exported as a 4K MP4.